**Meeting ID, Meeting Number and missing Zoom meetings**

The Meeting ID returned by Zoom's API is the same as the Meeting Number that the client shows, according to the Zoom plugin's error-code reference in Anthropic's knowledge-work-plugins repository. Confusing the two terms is nonetheless among the usual reasons a join through the Zoom Meeting SDK for Web cannot find its meeting. A mistyped meeting number and a deleted meeting are the other two. The SDK then reports "Meeting does not exist", under code 3001 or its alternate, 3610.